**A 400 error from Claude Sonnet 4.6 on Bedrock through `ant`**

A request to Claude Sonnet 4.6 on Amazon Bedrock can return a 400 error when it sends API version `2026-10-21`, and that version is what the `ant` CLI sends by default. The same gap covers every Claude model numbered 4.6 or lower on the `bedrock-runtime` endpoint, including Claude Opus 4.6. The fix is to supply the request body on stdin and, inside it, set `anthropic_version` to `bedrock-2023-05-31`.